Every product squad at Lucia's retail company names and structures its endpoints a little differently, though an architecture lead wrote down a convention long ago. She wants a first, small step toward having the coding agent follow it.

Anthropic's AI-native SDLC playbook suggests starting with skills, which are version-controlled instructions Claude applies, by choosing a single piece of knowledge that is currently enforced unevenly. Its examples are a security standard, an API design convention, and a brand rule. An engineer then writes the skill from the policy owner's source of truth, with Claude helping.

Little is needed up front. The playbook lists the infrastructure as one policy that has a named owner and a written source of truth, which Lucia already has. A CLAUDE.md file helps, since it keeps the agent's working knowledge in the repo, but the skill does not depend on one.